# Worked example: following one creator from queue to running session

A developer starts a Claude Code cloud session in a self-hosted environment, a public beta feature on Team and Enterprise plans. Her identity shows up first on the orchestrator and later inside the session.

**Stage 1: queued, no runner yet.** The orchestrator receives a work order, which is a signed token good for one use that authorizes spawning a single runner. It takes the creator identity from the work order and hands it to the `spawn-runner` hook in plain variables such as `CLAUDE_RUNNER_ACCOUNT_ID` and `CLAUDE_RUNNER_ACCOUNT_EMAIL`. The session token isn't verified here, and the orchestrator doesn't verify the work order's signature itself. Trust rests on the delivery channel: the orchestrator's connection to Anthropic, authenticated by the environment secret.

**Stage 2: running.** The session holds a signed JWT in `CLAUDE_CODE_SESSION_ACCESS_TOKEN`. A wrapper script prints the `act` claim with the runner binary's `decode-token` subcommand, which checks signature and expiry only:

```bash
"$CLAUDE_RUNNER_CLAUDE_BIN" self-hosted-runner decode-token | jq -e '.act'
```

The output is the whole delegation path, read from the outside in:

1. `act.sub` names the developer directly, since the creator is always the outermost actor.
2. `act.act` is the runner that spawned her session, with subject `ccr:runner:<runner_id>`.
3. `act.act.act` is the environment whose secret admitted that runner, with subject `ccr:pool:<pool_id>`.
4. `act.act.act.act` is the identity that created the environment secret used at the runner's registration. Nothing is nested below it.